**Q: Can I put a PDF's raw bytes straight into a Claude API document block, or does the file need converting?**

Convert it first. According to the Claude Cookbook notebook on uploading PDFs, published August 15, 2023, base64-encoded bytes are the format required for the PDF document block in the Claude API. Base64 is an encoding that represents binary data as text characters. The notebook therefore reads the PDF, encodes it as base64, and only then places it in the message.

The encoded string goes in the `data` field of the block's `source`. In this Python example it is stored in `base64_string`:

```python
{"type": "document", "source": {"type": "base64", "media_type": "application/pdf", "data": base64_string}}
```